**Finance asked whether Anthropic charges us for tokens we didn't write. Someone saw that Claude's counter can include extras. What do I tell them?**

Tell them the answer is no. A count returned by `messages/count_tokens`, Claude's token counting method, might include tokens that Anthropic adds automatically for system optimizations. These are called system-added tokens, and you are not billed for them. Billing reflects only your own content.

The consequence for finance is that the counted figure and the billed figure need not be identical: the count can contain tokens that never appear as a charge. Separately, the count is an estimate, and the input tokens used when the message is created might differ from it by a small amount.